A developer building a classroom scheduling assistant has generated a CA on his VM, yet the Claude Console still shows a **Needs certificate** badge beside his tunnel's name.

Generating the CA locally doesn't tell Anthropic about it. In the manual Docker Compose install of MCP tunnels on Claude Platform (research preview), the developer registers the CA certificate, and Anthropic verifies the proxy's inner TLS handshake against it.

On the tunnel detail page, scroll to **Certificates** and click **Add certificate**. There are two ways to supply the file. **Choose file** uploads `data/ca.crt` directly, and the modal window accepts `.pem`, `.crt` and `.cer`. Alternatively, print the certificate and paste its contents:

```bash
cat data/ca.crt
```

The badge goes away once a certificate is registered. With programmatic access this step isn't manual, because the setup component registers the CA.